Priya, the volunteer coordinator at an animal rescue, has been adding new colleagues to the rescue's Claude account for months. The director now asks her to write the rules for staff AI use and put the matching settings in place. She isn't sure her access reaches that far.

She should check Organization settings > Members before starting. Claude Academy's nonprofit tutorial on data handling and AI use policy, which covers Team and Enterprise plans, is meant for the person in charge of the organization's Claude settings who holds the Owner or Primary Owner role. If the Members page lists Priya as an Admin, she needs to pair up with an Owner. An Admin can invite and remove people but can't change the organization settings that the tutorial's third phase configures, while an Owner can.